Charts, diagrams, and 3D designs are the three kinds of material that Anthropic named when describing a gain in understanding in one of its two 5.6 models. The changelog entry announcing both models attributed this improvement to Claude Opus 5.6, the same model that Anthropic says can handle complex jobs such as auditing a large codebase.